**Hosts where `sshHostSandboxUnavailable` is limited**

`sshHostSandboxUnavailable` tells Claude Desktop on 3P whether to run or refuse SSH sessions when the sandbox cannot start on the host, but two host setups restrict it. Where the host's launcher locates Claude Code, the key has no effect. Where the host's managed settings replace the administrator's, the key applies only if the settings on that host turn a sandbox on. A host's own settings can require a sandbox, with the side effect that they also apply outside SSH sessions.